**When skills survive a move to Claude Enterprise**

Whether members keep their skills on the way into Claude Enterprise depends on the type of move. A personal Claude account brought in by a domain claim leaves its custom skills behind. When an entire organization moves up from Claude Team, the skills are kept, though members see them again only after an admin re-enables them. The path that preserves skills is the whole-organization Team-to-Enterprise migration.